A video of a distant phenomenon cannot be the primary hook of a K–2 science lesson, and abstract explanations are excluded too, because the phenomenon has to be directly observable. Students must also gather data before the teacher explains anything, and their main form of representation is the model, a drawing that shows mechanism and does more than illustrate. These three rules are the "Non-negotiables for K–2" in `references/science.md`, the science file of the `k12-lesson-plan-creation` skill in anthropics/k12-teacher-skills.